The output template of the privilege-log-review skill, in Anthropic's claude-for-legal litigation-legal plugin, states the applicable rule with pinpoint cites marked `[UNCERTAIN — verify currency]` and counts entries by state. It contains a table of flagged entries giving the issue, evidence for privilege, evidence against and the question; a table of recommended removals that are recorded but not executed; a count of privileged entries; and pattern observations. The template states: "Attorney must review all ⚠️ and ❌ before any action."